A chief operating officer is writing the closing paragraph of a proposal to bring Claude into the firm's engineering, data, and security groups, and a partner asks what the firm should expect to get from it. Anthropic's guide "The AI investment firm" states a back-office outcome in three parts. Engineering teams build more. Junior engineers start from the house standard. The security team can inspect the controls around Claude. These are Anthropic's stated outcomes for the back office, given without figures attached. The chief operating officer can cite each one to a different audience: output for the engineering head, a starting point for new hires for the hiring managers, and inspectable controls for the security team.